The procurement officer for a mid-sized American city has approval to look into Anthropic's AI for municipal staff, and she needs to know the first step to take.

For Claude for Government, Anthropic's FedRAMP High authorized product, the first step is a request through Anthropic's Contact Sales form. On that form she chooses "Government & Public Sector" as her industry. Her city fits the stated eligibility, because the product is available to US federal, state, and local government agencies and to qualifying public sector organizations.

If her IT colleagues want more information before she submits anything, Anthropic points to two places: the Claude for Government administrator guide and its Sales team.